**Checklist for a GitHub trigger that didn't fire on a pull request**

A GitHub trigger on a Claude Code cloud scheduled task (formerly a routine, in research preview) skips some pull request events, and three checks cover the reasons. First, see whether the PR comes from a fork, since forks don't start sessions. Second, see whether it is a draft, because opening or updating a draft doesn't start one by default. Third, for a public repository, confirm that the PR's author and the person who caused the event both have write access. The task's **History** list omits events skipped for any of these reasons.